Two hundred test tickets for a Claude-powered game studio support bot appear as one flat list. The developer wants them grouped by topic, wants language and difficulty visible, and also has annotator notes to keep somewhere.

In the `/claude-api build-eval` results format, each `results.jsonl` row has an ordered `tags` list. The first entry, `tags[0]`, is the primary grouping key, such as topic, task type or difficulty bucket, and becomes the section header in the eval table. Later entries render as chips next to the prompt in both the eval and transcript views.

```json
{"tags": ["refunds", "hard", "German"]}
```

Short labels needed to read a score belong there: difficulty, source, user segment, language. Sidecar data such as provenance IDs or raw annotator notes goes in `meta`, which is carried through but never rendered.